`resp.ToParam()`, `anthropic.NewToolResultBlock` and `anthropic.NewUserMessage` together grow the message history of a manual tool loop in the Anthropic Go SDK. The first converts the `Message` response into a `MessageParam`, appended before the tool calls are processed. The second builds one `tool_result` block from `(id, content, isError)`. The third is variadic and wraps all the results as one user turn. Here `block.ID` is the tool call's ID.

```go
messages = append(messages, resp.ToParam())
toolResults = append(toolResults, anthropic.NewToolResultBlock(block.ID, result, false))
messages = append(messages, anthropic.NewUserMessage(toolResults...))
```